**Q: My understanding is that models only cope with short, plain PDFs. Do I need to strip mine down to simple text before giving it to Claude on Amazon Bedrock?**

That belief doesn't match how PDF support works here. When you send a PDF to Claude on Amazon Bedrock, Claude analyzes the entire PDF content, and it can process multi-page documents that have complex layouts, images, and structured information.

A Claude Academy example shows this with a PDF of the Wikipedia article on Earth. The file `earth.pdf` was read as binary data, sent in a `"document"` content block, and paired with the instruction "Summarize this document in one sentence". Claude successfully summarized the article, which demonstrated its handling of a multi-page document with that mix of layout, imagery, and structure.